`output_config: {effort: ...}` set to a lower value changes four visible things about an agent built on the Claude API, on models that support effort. Claude makes fewer tool calls. The calls it does make are more consolidated. It writes less preamble, meaning introductory text ahead of its work. Its confirmations become terser. These changes reflect what the parameter adjusts: the tradeoff between thoroughness and token efficiency, with lower values favoring efficiency.